**Linked accounts** in Anthropic's Verification Portal is the wrong starting place for one kind of AWS account link. If a platform wants Enterprise Frontier Safeguards or zero data retention (ZDR) for the AWS account, the link always begins from AWS. The Anthropic account team explains how that is done. Links of this kind let Anthropic tie user profile IDs on Amazon Bedrock requests to the platform's end customers.